**Troubleshooting: Inference hooks can't reach your endpoint**

Inference hooks (Claude Enterprise only) send prompts and tool calls to your AI security server for a verdict. When the URL or the connection is at fault, **Recent errors** on the settings page shows one of three types, all in the `webhook_error` category. They differ in whether they count toward the circuit breaker, which stops enforcement after sustained failures attributable to your server.

**`DlpWebhookBlockedError`.** No request was sent, because the URL can't be parsed or isn't an `https://` URL on port 443. Correct the scheme, port or syntax. The breaker ignores this error.

**`DlpWebhookDisallowedAddressError`.** The host written in the URL is `localhost`, an IPv6 address, or a private or internal IP address. Use a publicly routable host. This error does count toward the breaker.

**`DlpWebhookTransportError`.** The connection broke or never completed. Look for a hostname that doesn't resolve, a refused or reset connection, or a failed TLS handshake. A hostname that resolves to a private address also lands here and not under the disallowed-address type. If your side looks correct, the cause can be a network problem at Anthropic. This error doesn't count toward the breaker.

A fourth type, `DlpWebhookRelayError` in the `relay_error` category, means the failure happened inside Anthropic's systems, usually without your server being contacted. It doesn't count either.

In shadow mode, where verdicts are returned but a deny blocks nothing, no error type counts toward the breaker. If the panel shows no errors at all, check your server directly, because unreadable counters also display as zero failures.